The zero data retention (ZDR) status of progress updates is "eligible", with one qualification: restrictions apply to Covered Models. Progress updates are the short notes that Claude writes between tool calls for the person watching an agent. They are in beta on select models, and the Messages API shows them when `thinking.display` is `"updates"` and the request carries `thinking-display-updates-2026-08-18`.